**Listing plugin versions on the Claude platform: newest one comes first, correct?**

Correct. List Plugin Versions, part of the beta organization Plugins API, returns a Plugin's versions ordered newest first. The request is a `GET` on the Plugin's versions path, with the Plugin's ID in place of `{plugin_id}`:

```
GET /v1/organizations/plugins/{plugin_id}/versions
```

The same path accepts `POST` for Create Plugin Version, so the HTTP method decides whether you are listing versions or adding one. Keep in mind that the newest version is not necessarily the one members are served: a newly uploaded version becomes the served version unless the Plugin's served version has been pinned.